Bad actor mode, the batch mode of the Claude for Manufacturing breakdown-diagnosis skill that ranks assets by downtime, holds that "An asset with no history is not a good actor." Such an asset is unreported. The mode tells Claude not to let a machine with no maintenance records sit at the bottom of the ranking implying reliability. Claude is to list unreported assets separately and say so, following the plugin's shared file `absent-is-not-zero.md`.